An organization preparing to host a Claude Corps fellow will have agreements to sign, and the other parties to them are CodePath and Social Finance. What gets signed, when the signing takes place, and what the grants involve are all explained in an on-demand webinar for Cohort 2 host applicants. Anthropic presents it together with those two organizations under the title "Claude Corps Cohort 2: How to Become a Host Organization".